**Q&A: The `servers/` Directory in the anthropics/healthcare Repository**

**Q: I was browsing anthropics/healthcare on GitHub and opened the top-level `servers/` folder expecting code. It seems empty. What is it supposed to hold?**

You saw it correctly: the folder's README says "Nothing here yet." The top-level `servers/` directory in anthropics/healthcare, the repository behind Claude for Healthcare, is set aside for the source code of customer-hosted MCP servers. These are standalone deployables, meaning servers that the customer runs, intended for data that never leaves the customer's network. The README gives two examples of such data: clearinghouse 835s and eligibility. The directory therefore describes a place and a purpose for this kind of server, but as of that README it contains no packages to run.

**Q: How are packages in anthropics/healthcare's `servers/` meant to be run?**

They follow the `modelcontextprotocol/servers` convention, which has two parts. First, each package is runnable via `npx` or `uvx`. Second, a plugin points to the package by `command` in its `.mcp.json` file. A plugin that needed one of these customer-hosted MCP servers would thus reference it through the `command` in that plugin's own `.mcp.json`. This is the stated convention for the top-level `servers/` directory of the anthropics/healthcare repository. Its README also says that nothing is in the directory yet, so the rule describes how packages placed there work, and there is no package there to launch so far.

**Q: I've already installed the Claude for Healthcare plugin from the marketplace. I assume anything that lands in the repo's `servers/` directory gets installed the same way, with `/plugin install`?**

No. Packages in the top-level `servers/` directory of anthropics/healthcare are npm or PyPI artifacts, not installable plugins. The commands that you used apply to the healthcare plugin itself:

```bash
/plugin marketplace add anthropics/healthcare
/plugin install healthcare@healthcare
```

A package from `servers/` is a different kind of thing: a customer-hosted MCP server, runnable via `npx` or `uvx` and referenced by `command` in a plugin's `.mcp.json`. A plugin can refer to such a package, but the package is not a plugin. The directory's README says it holds nothing yet.

**Q: My understanding is that the FHIR connector in anthropics/healthcare comes with the healthcare plugin and isn't kept in the root `servers/` folder. Do I have that right?**

Yes, that is right. The FHIR connector ships bundled inside the healthcare plugin, under `plugins/healthcare/servers/`. The repository has two paths that end in `servers/`, and they serve different purposes. The top-level `servers/` directory is meant for customer-hosted MCP server source, packaged as npm or PyPI artifacts, and its README says that nothing is there yet. That same README directs readers to `plugins/healthcare/servers/` for the FHIR connector. Anyone searching the anthropics/healthcare repository for the connector should look inside the plugin's directory and not at the repository root.